A marketer makes a note, and an AI assistant offers to draft content for those topics. This scenario was presented as a vision for the future, not an existing feature, in an Anthropic case study that also said Claude would remain the foundation of the company's AI capabilities. The vision belonged to Kyle Coleman, Chief Marketing Officer of the go-to-market AI platform Copy.ai.